**Q: Say one of the subagent reads fails to launch during `/pre-meeting`. I'd guess Claude just dispatches it again?**

It is told not to. The pre-meeting skill of Claude for Financial Advisors says no such failure is fixed by dispatching the same read again. Claude instead does the read itself, inline, with the same system, tools, schema and window. This applies when a dispatch errors, is refused because the concurrent-subagent limit is reached, returns `CANNOT CALL`, or hasn't come back when the turn would otherwise end. The research-platform read is excepted and has its own rules.

Every read must finish within the turn, since a slower prep doc is the fallback and a half-built one never is. An `IDENTITY MISMATCH` return doesn't count as outstanding; it is a question for the advisor.